**Interior Design AI: what the plugin makes and what it contains**

Interior Design AI is a plugin listed in the Claude marketplace on claude.com. It calls itself a "room plan studio," and its listing sums up the job in one line: "turn a room brief into a finished top-down furniture plan with a style palette, saved in your MegaScenes library." The input is therefore a room brief, meaning a description of the room to be planned. The output is a furniture plan drawn top-down, as if seen from above, together with a style palette. The finished work is kept in the user's own MegaScenes library.

The listing also makes a claim about method: "Room plans composed without a generative media model." By the plugin's own account, then, no generative media model is used in composing the plans.

Two components come with the plugin. The first is a connector, the part that links to an outside service. It is named Interior Design AI Megascenes, and it connects to megascenes.com. The second is a skill, a set of instructions for Claude with a note on when they apply. Its name is `room-plan-composition-megascenes`. The skill is meant for cases where a person wants a finished top-down room plan, and it directs Claude to create the finished file with MegaScenes and then give the person the link to that file.